**TypeScript Best Practices in the mcp-builder guide**

The mcp-builder skill's Node/TypeScript MCP server guide, in Anthropic's anthropics/skills repository, lists seven TypeScript best practices for servers built on v1 of `@modelcontextprotocol/sdk`:

1. Enable strict mode in tsconfig.json.
2. Define clear interfaces for all data structures.
3. Avoid `any`, using proper types or `unknown` instead.
4. Use Zod schemas to validate external data at runtime.
5. Create type guard functions for complex type checking.
6. Always use try-catch with proper error type checking.
7. Use optional chaining (`?.`) and nullish coalescing (`??`) for null safety.

The guide is intended only for projects that already depend on v1.